An open-source maintainer wants an agent to read through a library that anyone can view on GitHub. He has been creating an access credential purely to attach the project, which seems pointless for public code.

Managed Agents sessions removed that step in version 0.125.0 (2026-09-10) of the Anthropic TypeScript SDK. The release added support for mounting public GitHub repositories in a session without an `authorization_token`. With 0.125.0 or later, he can leave `authorization_token` out when mounting the library. The change was stated for public repositories only.

Version 0.125.0 also added auto mode tool permissions for Managed Agents, an entry that appeared again in the notes for 0.126.0 (2026-09-15). Upgrading to 0.125.0 gives the maintainer both the token-free mounting of public repositories and the auto mode permissions.